**Tracing a login flow through the Compliance API Activity Feed: what identifies the person before and after they get in?**

The `actor.type` value differs, and so do the fields. An action that occurs before sign-in completes, such as `sso_login_initiated`, uses `unauthenticated_user_actor`, with `unauthenticated_email_address`, `ip_address`, and `user_agent`.

A signed-in claude.ai or Claude Console user appears as `user_actor`, with `email_address`, `user_id`, `ip_address`, and `user_agent`. The email field has a different name on each type, so check `actor.type` first and then read the matching field. One caution applies to `user_actor`: a process that Anthropic runs on the user's behalf can also be recorded under that type.